# Workspace scope and workspace binding on the Anthropic Admin API

Workspaces affect API keys and OAuth tokens very differently on the Admin API, the set of `/v1/organizations/*` endpoints that manage an Anthropic organization.

For an API key, workspace scope is nearly disqualifying. A workspace-scoped key does not work on these endpoints, and `GET /v1/organizations/me` is the single call that admits it. The keys that cover most of the Admin API are Admin API keys, which carry the `sk-ant-admin` prefix and which organization admins create in the Claude Console, and organization-scoped keys linked to a user or a service account. The separation also runs the other way: the Messages API accepts neither an Admin API key nor an OAuth token that holds the `org:admin` scope alone.

For an `org:admin` OAuth token, a workspace binding matters far less. A token bound to one workspace is not limited to that workspace when it calls Admin API endpoints, so binding should not be treated as a way to narrow an administrator's reach there.

One group of endpoints does look at the binding. The organization webhooks endpoints, `/v1/organizations/webhooks`, cannot be used with a token bound to any workspace other than the Default Workspace. Three credentials work for them:

- an Admin API key;
- an `org:admin` token bound to the Default Workspace;
- an `org:admin` token bound to no workspace.

The last kind comes from an `ant` CLI login that meets three conditions: the profile is new, `org:admin` is the only scope requested, and the base URL is given explicitly.

```bash
ant auth login --profile org-webhooks --scope "org:admin" --base-url https://api.anthropic.com
```

Here `org-webhooks` is an example name for a profile that does not exist yet.